**Q: Budget isn't tight, so I planned to put Claude Fable 5.2 behind our deep-research feature without testing. Bad idea?**

Test it first, because Anthropic's research benchmark result doesn't support the premium. On the 44 DeepResearch Bench II tasks scored for every model, run at default effort on the Messages API, Claude Fable 5.2 cost 4.3 times as much as Claude Sonnet 5.5 and showed no measurable gain in score. Against Claude Opus 5.5 it cost 2.9 times as much and scored 1.9 points lower.

Your tasks may differ from that benchmark, which is why the benefit of a more expensive model has to be measured on your own workload. Run Sonnet 5.5, Opus 5.5 and Fable 5.2 on real queries, after checking Fable 5.2's data retention requirements.